For a genealogy website's repair agent, a developer sketches a design in which the working model occasionally asks a stronger one for guidance. His budget assumes that the guidance will shrink the working model's own bill.

On Claude Platform this is an advisor pairing: an executor model does the task and consults an advisor model. Anthropic measured a Claude Opus 5.5 executor at `high` effort with the released Claude Fable 5.1 as advisor on its internal agentic-coding benchmark of 370 repository tasks. The pairing scored 90.1% at $2.92 USD per attempt, with $1.36 USD for the executor and $1.55 USD for the consultations.

Claude Opus 5.5 alone at `high` cost $1.38 USD per attempt and solved 88.4%, so the advice saved almost no executor cost. With this executor, his budget should treat the consultations as an added expense.